**Will my `code_execution_result` check still match?**

*Before I ship the move to `code_execution_20250825`: our logger looks for `code_execution_result` to capture output. Since Claude will still be running Python, I assume that type keeps arriving?*

It won't. `code_execution_result` belongs to the legacy tool, `code_execution_20250522`. With `code_execution_20250825` or later, the Claude API no longer sends those Python execution blocks. Bash commands produce `bash_code_execution_result`, and file operations produce types matching `text_editor_code_execution_*_result`. A Bash result arrives nested in a block like this:

```json
{
  "type": "bash_code_execution_tool_result",
  "tool_use_id": "srvtoolu_xyz789",
  "content": {
    "type": "bash_code_execution_result",
    "stdout": "42",
    "stderr": "",
    "return_code": 0,
    "content": []
  }
}
```

Review the logger, and any other code that reads responses programmatically, against these types before you release.